The quote for one complete test pass of a Claude-powered city service-request router came in at double what the department can spend, and the developer is tempted to drop testing and ship the new prompt.

Three levers bring down the cost of a full eval run. The first applies when a model grades the outputs: that grading model, the judge, can be switched to a cheaper one. The second is to cache more aggressively. The third is to trim the input set to the discriminating cases, found by ranking a small pilot run's cases by signal and keeping the top K.

Trimming has a condition. The K cases run every round, the full set still runs once on the baseline and once on the winner to confirm, and the two populations are never mixed in one comparison. A changed case count also calls for a new estimate.